**Where RICE and MoSCoW appear in Anthropic's PM plugin**

RICE and MoSCoW are the two prioritization frameworks that Anthropic's Product Management plugin lists for roadmap work. They are grouped with two other subjects, roadmap formats and dependency mapping, in a single skill called `roadmap-management`. That skill ships with the plugin, which Anthropic designed primarily for its agentic desktop application Cowork and which also works in Claude Code.